Multi-agent orchestration is the scale-up pattern in Anthropic's financial services guide to building autonomous AI agents. According to the guide, the pattern enables sophisticated workflows in which specialized agents collaborate to solve complex financial problems. Two examples of such problems are given: comprehensive due diligence and multi-asset portfolio optimization. The guide introduces it under the heading "Scale up: multi-agent orchestration".